Scheduling user interviews, partnering on prototypes, and shipping code are three kinds of work that Karan Ahuja does with Anthropic's proactive agent. Anthropic cites his case to show that the people who make the product also rely on it to build that product. Ahuja leads the team behind the agent, which is Claude Duet.